After setup generates a replacement certificate authority (CA) for a Helm-installed Claude Enterprise MCP tunnel, the restart should happen only when the stored certificate verifies against that CA. These commands decode `ca.crt` from the `mcp-tunnel` Secret into the working directory, replacing any file of that name, and pipe the decoded `tls.crt` into OpenSSL. The `&&` chain holds back both rollout commands if verification fails.

```bash
kubectl -n mcp-tunnel get secret mcp-tunnel -o jsonpath='{.data.ca\.crt}' | base64 -d > ca.crt
kubectl -n mcp-tunnel get secret mcp-tunnel -o jsonpath='{.data.tls\.crt}' | base64 -d |
  openssl verify -no-CApath -no-CAstore -CAfile ca.crt &&
  kubectl -n mcp-tunnel rollout restart deployment/mcp-tunnel &&
  kubectl -n mcp-tunnel rollout status deployment/mcp-tunnel
```

This step of the replacement is titled **Serve the new certificate**.